**Q: If one of my browser driver's methods throws, does the run crash? I usually just rethrow with `String(err)`.**

The run keeps going, and that habit is the risk. In the Anthropic TypeScript SDK's beta browser toolset (`browser_toolset_20260801`), a `ToolError` or any other exception thrown by a member has its text read by the model without redaction. Write error messages as fixed phrases with no paths or URLs in them, and never use `String(err)`. The same rule covers the `download_failed.error` text your driver reports.

`ToolsetUsageError` is the exception to the pattern. It signals a mistake in your own code or options, so it propagates and stops the run.